Pilot programs at a warehouse-robotics software vendor last a few weeks, and the team wants a teardown script that removes a prospect's record at Anthropic while keeping the workspace for the next prospect.

That plan fails if the record is tied to the workspace. The record is a Claude API user profile, which represents one end customer and has a `uprof_` ID. It becomes attached when `user_profile_id` is set in Create Workspace or Update Workspace. To delete an attached user profile, the vendor first has to archive the workspace, and archiving can't be undone.

The teardown order is therefore fixed: archive the workspace, then delete the user profile. A team that wants one workspace to outlive many pilots can skip attachment and send each prospect's ID per request in the `anthropic-user-profile-id` header instead.